A non-empty `initial_events` list is the one-call way to start work in Claude Managed Agents (beta). When the list accompanies the request that creates a session (an agent instance within an environment), the agent loop starts during that same call. The new session is created directly in the `running` status, and the developer sends nothing further to get it going. The alternative takes two requests: the first creates the session, and the second sends it a user event that starts the work.